**"Create Meeting from Chat": skill chaining in the Zoom plugin**

"Create Meeting from Chat" is the first skill-chaining example in the Team Chat bot use case of the Zoom plugin, in Anthropic's knowledge-work-plugins repository. Skill chaining here means passing one request through several skills in turn. The user types `/bot schedule a team standup tomorrow at 10am for 30 minutes`. The `zoom-team-chat` skill receives the command via webhook, the LLM parses a "create_meeting" intent, `zoom-rest-api` creates the meeting, and `zoom-team-chat` sends a confirmation with buttons.